**Check where a path leads before opening it**

An application meant to work inside one project folder receives a file path from Claude along with a request to read or write there. Acting on it unchecked could touch files beyond that folder, because the operation runs on the developer's local filesystem. Validating the path first prevents this. The risk is called directory traversal, and file path validation is the security measure that guards against it in implementations of the Claude API text editor tool, `str_replace_based_edit_tool`.